Weeks ago, a property listings company connected an Amazon S3 bucket in the Claude Console and watched **Test setup** pass. Today an admin picks that bucket for a workspace for the first time, saves, and gets a refusal.

With customer-owned storage in Enterprise Frontier Safeguards (EFS, in beta), Anthropic runs the **Test setup** checks again the first time a bucket is selected for a workspace and saved. The Console shows the failed checks in a dialog. A failure can have either of two causes:

* A bucket setting, the bucket's KMS key, an IAM role, or an AWS organization policy changed after the test passed.
* Another Anthropic organization has used part of the setup, or, when the roles have fixed names such as `anthropic-efs-ingest`, the AWS account.

Here the dialog points to an IAM role edited last week. The admin has it corrected and saves the workspace again.